Two shortcuts may look tempting when the Claude Enterprise MCP tunnel proxy, `mcp-proxy`, rejects an MCP server's address and logs `IP validation failed`. One is to allow every IPv4 address, and the other is to switch the check off. Both leave the proxy without its defense against server-side request forgery, because IP validation is that defense. In configuration terms, the shortcuts to avoid are listing `0.0.0.0/0` under `upstream.allowed_ips` and using `disable_ip_validation`.